**Q: What does scArches stand for, and what is it good for?**

The name is short for single-cell architecture surgery. The scArches reference in the scvi-tools skill of Anthropic's bio-research plugin (in the `anthropics/knowledge-work-plugins` GitHub repository) lists four things that the method enables. It maps new data to existing reference atlases. It extends models with new batches or studies. It performs transfer learning without full retraining. It also preserves the structure of the reference while integrating the query, which is the new dataset being mapped. A lab with a trained reference model and a newly collected batch can therefore add that batch without training a model from scratch.